**sec-default loaded with `--plugin-dir`**

`sec-default`, the security mod that ships inside Claude Code, is a plugin folder like any other and can be loaded with `--plugin-dir`. Its one move that matters is `next.to`, which continues an event `e` past the user tier, where a person's installed plugins sit:

```ts
next.to(e, "append")
```

Claude Code refuses `next.to` outside a managed tier. Loading the folder with `--plugin-dir` consequently seats a plugin that can only pass, that is, call `next(e)`.